An engineer is drawing an architecture diagram for a tabletop game companion that sends the same long rulebook with every question. The rulebook gets reused between calls, and the engineer wants to label where that reused material sits and how long it lasts.

With prompt caching on the Claude API, two things are held: KV (key-value) cache representations of the cached content, and cryptographic hashes of it. Both exist in memory only and are never stored at rest, so the diagram should show no disk storage for them.

For duration, a standard entry has a minimum lifetime of 5 minutes and an extended entry has a minimum of 1 hour. These numbers are minimums. Once the lifetime ends, the entry is deleted promptly, though not immediately, so the label should not promise removal at an exact second.